A solo founder has already built his own agent setup and does not want to replace it. He needs it to see what users actually experienced, and he would rather try something without a sales call.

Subtext, session replay built for AI agents, fits around an existing setup. It works with Claude Code or any MCP-compatible agent. Users bring their own agent harness, meaning the software that runs their agent, and Subtext supplies the session context. Its Claude marketplace listing says Subtext is "the session context it was missing."

Getting started involves a code-first install and self-serve signup. There is a free tier, which the listing calls generous, and pricing is usage-based. As long as the founder's agent is MCP-compatible, he can keep it and connect Subtext to it.